Research prompts for Claude's latest models, such as Claude 4.6 and later, benefit from two basics and one addition. The basics are clear success criteria, meaning a definition of what a successful answer to the question looks like, and source verification, meaning a request to confirm information across multiple sources. The addition, for complex tasks, is a structured approach built around competing hypotheses. That structure helps Claude proceed methodically through large corpora and critique its own findings in repeated passes.